# Anatomy of a follow-up batch request

What goes into the second Message Batch after a Claude request pauses? With Resumable Messages, in beta on the Claude API, the follow-up request has four parts to get right.

**The header.** The `resumption-2026-10-08` beta header goes on the creation of every batch, the follow-up batches included. SDK users call the beta batch methods.

**The `resumption` parameter.** In the first batch, the `params` of any request that might need resuming include:

```json
"resumption": { "type": "enabled" }
```

After a pause, the new request adds the token from the paused result:

```json
"resumption": { "type": "enabled", "token": "Er0BCkYIBxgC..." }
```

**The closing message.** Claude can't continue without its earlier output. The request ends with exactly one `assistant` message, and that message holds the `content` blocks (`Content` in C# and Go) from all responses of the turn. In a third batch, this means the blocks of the first and second responses together in a single message.

An exception applies when nothing is complete. Suppose `claude-opus-5-6` paused partway through its opening `thinking` block. That block is incomplete and so carries no signature, which arrives only at completion. With zero complete blocks, the request gets the token and no added `assistant` message.

**The delivery.** Submit the new batch promptly once the results are available, and leave streaming off, as the Message Batches API doesn't offer it.

One follow-up may not be enough. After each batch ends, look for another pause, build the next request in the same way, and stop when the turn has ended.